Photos of water-stained concert posters arrive daily at a music-memorabilia auction house. Its developer wants two things from each one: a catalog description, and a retouched picture with the stains removed. She plans to send both jobs to Claude Opus 4.6.

Only the first job suits the model. Claude Opus 4.6 accepts text and images as input, and its output is text. It can look at a poster photo together with the seller's notes and write out the band name, the venue and a condition report. It cannot hand back an edited picture, so the retouching step has to happen somewhere else in her pipeline.

On the Claude API, her description requests name the model as `claude-opus-4-6`. Claude Opus 4.6 is a legacy model that remains available, and Claude Opus 5.6 is the current Opus model to consider for migration.